**I'm about to have Claude make a three-segment promo with the QuickDesign skill. Does it start by writing the video prompts?**

No. The QuickDesign skill, in the anthropics/claude-plugins-community repository, has a narrative-arc reference that tells Claude to put the storyline first for any multi-segment video. Before drafting a single prompt, Claude writes a one-line beat for each segment, a beat being the step of the story that the segment delivers. The reference gives this example: "Seg 1: pointing at the panda. Seg 2: hand drops, turns to camera. Seg 3: smiles, slight wave." The prompts are drafted afterward, and each one is written to advance that planned progression of open, reveal and close.